Claude Haiku 3.5 became available on the Claude API on November 4, 2024. At launch it was a text-only model. That limit describes the initial release: on February 24, 2025, Anthropic added vision support to Claude Haiku 3.5, which enabled the model to analyze images. Between those two dates the model handled text alone.